"Don't bail early" is a block in Anthropic's warehouse skill skeleton (June 3, 2026), the outline of its main warehouse skill for Claude. It lists grounds on which Claude must not fall back to raw SQL, each paired with a rebuttal written in advance. The excuse of custom date filtering or cohorts is answered by noting that time-dimension specs cover them. The excuse "needs a join" is answered by noting that the metric layer already encapsulates its joins. A placeholder marks 3–4 more excuses that agents use to skip the governed semantic layer.